"Deploying Claude Enterprise with confidence: The five decisions that shape your rollout" is a Claude Academy course filed under "Learn the products". It contains 14 lessons and 1 quiz, its listed duration is 2.5 hr, and it offers a completion badge. No other course in that group has a listed duration as long.